**Running a Python query against external session storage**

To have a Python agent's transcript mirrored to an object store, key-value store, or database so that another host with a matching working directory can resume it, give `query()` a `SessionStore` adapter. Anyone porting from TypeScript should note that `startup()` does not exist in the Python Claude Agent SDK. For `query()`, the adapter is supplied by setting `session_store` in `ClaudeAgentOptions`, as in `ClaudeAgentOptions(session_store=store)`, where `store` is your adapter instance.